The **Platform Zero Data Retention terms** are accepted in Anthropic's Verification Portal when you set up zero data retention (ZDR) for end customers, your company's customers, on Amazon Bedrock. Within 10 minutes of the portal opening, the admin signs in to the chosen organization, even if the browser is already signed in. The admin then links the AWS account, even if it is already linked to this organization, choosing **Customer use** if asked about its purpose. Accepting the terms comes last, and linking alone suffices if your company accepted them earlier.